A small animation studio wants an agent to batch-rename and convert render output with shell scripts. One engineer would rather not run any extra machines. Another points out that the studio already operates its own servers. They need to know where the commands would actually execute.

In Claude Managed Agents (beta), that choice is made in the environment, which is the configuration for where sessions run. A session is a running agent instance doing one task. There are two options. An Anthropic-managed cloud sandbox is secure and comes with preinstalled packages and network access. A self-hosted sandbox runs on your own infrastructure.

The studio creates the environment as its own step, apart from the agent definition, and each session references both. Either kind of sandbox requires an organization without HIPAA readiness enabled.